A practice profile built from a small sample has to say so throughout. When a team keeps contracts in scattered Drive folders without a contract lifecycle management (CLM) system, templates and just 3-5 signed agreements are accepted as better than having nothing. Claude then marks each section of the written profile of the team's positions with the flag `[LIMITED DATA — N agreements reviewed]`. This rule for poor-visibility teams is set by the cold-start-interview skill of the commercial-legal plugin, in Anthropic's claude-for-legal repository.